**The read-back check after setting `always_ask`**

The read-back is step two of requiring approval on an existing agent in Claude Managed Agents on Amazon Bedrock (beta). Once the agent has been updated with `{"type": "always_ask"}`, read it again and inspect the per-tool entries in `configs` (C#, Go: `Configs`). If one shows another permission policy, send a further update with `{"type": "always_ask"}` on that entry. This second update replaces `tools` (C#, Go: `Tools`) just as the first did. Include everything that should stay, above all the entries that disable tools, since leaving one out can enable its tool.